**Shared `max_tokens` of 4,096 across all calls, compaction included**

*One config value drives every request in our service. Any reason to special-case the summarize request?*

Yes, override it there. A summary from on-demand compaction (Claude API beta `compact-2026-09-04`) can be cut off, and then you receive no `compaction` block at all: a 200 with empty `content` and `stop_reason: "max_tokens"`. Set `max_tokens` to 16,000 or more on the compaction request:

```json
{
  "max_tokens": 16000,
  "compaction": {"type": "summarize"}
}
```

That fragment shows only the two relevant fields. If the compaction request is streamed and runs at a high effort level, go further: use 64,000 at `xhigh` effort and the model's output limit at `max` effort.